**Got a file ID. How do I pull down the actual file?**

Request the `/content` path. In the Claude Files API, that operation is DownloadFile:

```http
GET /v1/files/{file_id}/content
anthropic-version: 2026-10-21
x-api-key: <key>
```

The suffix is what selects the download. A `GET` to `/v1/files/{file_id}` with nothing after the ID is a different operation, GetFile, and it returns the file's metadata instead of its contents. Both use `GET` and the same `file_id`, so check the end of the URL if you receive the wrong kind of response. No `anthropic-beta` header is required, because the Files API is out of beta. The key can also be sent as `Authorization: Bearer <key>`.